Supermetrics Ads & Marketing Analytics, a Claude marketplace plugin, lists several kinds of monitoring among its features: weekly reports, daily checks, audits and alerts. According to its listing, these cover ROAS (return on ad spend), search terms, wasted spend, budget pacing and ad fatigue. The listing also offers agency client reports, dashboards and campaign management.